**Q: I want the actual pixel data from a participant's video so I can process it myself. What do I use in the Zoom Video SDK on Windows?**

Use `IZoomVideoSDKRawDataPipe`, which delivers raw YUV420 frames for custom processing. The Windows API reference in the Zoom plugin, a partner-built Claude plugin in Anthropic's `anthropics/knowledge-work-plugins` repository, lists three methods on it. Calling `subscribe(resolution, delegate)` starts the flow of frames to your delegate, the object you implement to receive them. Calling `unSubscribe(delegate)` stops it. Both return `ZoomVideoSDKErrors`. The third, `getVideoStatus()`, returns a `ZoomVideoSDKVideoStatus` that tells you whether the video is on. You get a participant's pipe from their `IZoomVideoSDKUser` object:

```cpp
IZoomVideoSDKRawDataPipe* pipe = user->GetVideoPipe();
ZoomVideoSDKVideoStatus status = pipe->getVideoStatus();
```